Five days, ten days and 45 days appear as unverified hints for Illinois landlord-tenant matters in a law clinic tool from Anthropic. The 5-day figure is the nonpayment notice (735 ILCS 5/9-209), the 10-day figure the lease-breach notice (735 ILCS 5/9-210), and the 45 days run from termination to deposit return under the city-specific Chicago RLTO § 5-12-080. Eviction responses get no number, only "short, often days not weeks" (735 ILCS 5/9-106.1 and local rule). A supervisor must confirm all four in `legal-clinic/references/plausibility-bands/IL.md` of the Claude for Law School Clinics plugin.